Over 100 organizations used one Benchling feature to accelerate their reviews of scientific documentation, Anthropic's case study on the company reported. The feature handles the first review pass automatically and flags errors and missing data ahead of any human reviewer, in order to improve data quality and the reproducibility of experiments. Benchling calls it Notebook Check, and it is powered by Claude.